**User profiles page after a connection ends**

The User profiles page is where a developer can see the result of an ended Linked billing connection: that customer's profile reads **Unlinked**. The status isn't final, because the developer can link the customer again using that same profile. Linked billing, which lets an app bill Claude API requests to a customer's Claude organization, is a beta feature of Claude Platform.